Platform support for structured outputs, Claude's feature for output that follows a JSON schema, is stable on all seven listed platforms:

- Claude API
- Claude Platform on AWS
- Amazon Bedrock
- Amazon Bedrock (bedrock-runtime)
- Claude Models on Google Cloud (Anthropic managed)
- Claude Models on Google Cloud (Google managed)
- Microsoft Foundry